# Worked example: reconstructing one Claude Code session from its events

An analyst wants to retrace a Claude Code session. It ran on v2.1.309 with the OpenTelemetry logs exporter on and `OTEL_LOG_TOOL_DETAILS=1` set, and the analyst knows its `session.id`.

**What ran?** The analyst pulls `tool_result` events, which cover executed calls, and reads `tool_parameters` and `tool_input` for the commands and files involved. Rejected Bash commands come from `tool_decision`, where `tool_parameters` is available and `tool_input` is not.

**Which calls went to MCP servers?** For Model Context Protocol (MCP) tools, `tool_result` records calls that ran without interruption. Beside `tool_name` and `mcp_server_scope`, the analyst finds `mcp_server_name` and `mcp_tool_name` in `tool_parameters` and the call arguments in `tool_input`.

**Under what permission mode?** Filtering `tool_decision` by `session.id` and listing `permission_mode` gives the mode each call was checked in, subagent calls included.

**Was network access refused?** Here the version matters. `safety_event` is relevant only for sessions on v2.1.307 through v2.1.311 that still send it, and this session does. An event whose `sandbox_violation_count` exists with a value other than `"0"` means the sandbox's network proxy turned down a connection or request from a Bash or PowerShell command.

**Did a hook block a result or turn end?** In the same `safety_event` stream, `category` `"hook_review"` marks those cases. The analyst reads `hook_event`, plus `tool_use_id` when a tool call is involved.